**Variance analysis in Anthropic's Finance & Accounting plugin**

A variance is the difference between a figure and the figure it is compared with. The Finance & Accounting plugin from anthropics/knowledge-work-plugins addresses variances through commands, skills and data connections.

The main tool is `/variance-analysis`, which decomposes variances into drivers and provides narrative explanations and waterfall analysis. The plugin's README shows it with two kinds of baseline, a prior period and a budget:

```
/variance-analysis revenue 2024-Q4 vs 2024-Q3
/variance-analysis opex 2024-12 vs budget
```

The first analyzes revenue variances between two quarters, and the second investigates operating expense variances against budget. A human step follows, in which the user reviews the waterfall analysis and provides context on unexplained variances. Variance analysis also appears in `/income-statement`, which produces a profit and loss statement (P&L) with period-over-period comparison.

Two skills cover the methods. The `variance-analysis` skill includes price/volume and rate/mix decomposition techniques, materiality thresholds, narrative generation and waterfall charts. The `financial-statements` skill supplies flux analysis methodology along with formats for the income statement, balance sheet and cash flow statement under GAAP presentation.

Among the connections the README suggests, two relate directly to this work. A data warehouse such as Snowflake or BigQuery serves financial queries, variance analysis and historical comparisons. A business intelligence (BI) platform such as Tableau or Looker supplies dashboards, KPIs and trend data for variance explanations. The other two suggestions are an ERP such as NetSuite or SAP (trial balances, subledger data, journal entries) and spreadsheets such as Google Sheets or Excel (workpapers, reconciliation templates, financial model updates).